The owner of a shop with no CAD connection needs hours for a new part that also goes out for black oxide. He assumes he is stuck without simulation software.

He is not. The feature path of the quote-build skill, in the Claude for Manufacturing plugin, always runs where a confirmed geometry estimate exists, with or without Fusion. It works per operation from the estimate's `features` rows.

Setup hours come from the operation's machine class in the plant's `Machine classes` table, with its basis tag. Tool changes equal count × `Tool change min`, also labelled with their basis. Outside processes such as his coating carry no machine time. Their lead time, for example "black oxide, 5 working days per lot", goes to the date check instead.